`client.Beta.Organization.Users.ListAutoPaging(ctx, params)` takes a context and a parameter value, and auto-pages through an Anthropic organization's members in the Go SDK. For this Claude Admin API call, `params` has the type `anthropic.BetaOrganizationUserListParams`, and its `Limit` field is set with `anthropic.Int`:

```go
params := anthropic.BetaOrganizationUserListParams{Limit: anthropic.Int(10)}
users := client.Beta.Organization.Users.ListAutoPaging(ctx, params)
```

The Go parameter types for other Admin API calls are named on the same pattern.